The owner of a small bakery wants Claude to handle her invoices, supplier emails, weekly staff schedules, and social media captions her way. Her plan is to write one giant set of instructions called "bakery helper" that covers all of it.

Custom skills are the right feature, since they teach Claude a person's specific workflows, but Anthropic advises organizing them by purpose. Separate skills for different purposes are recommended over a single skill meant to do everything. For the bakery, that means four: invoicing, supplier correspondence, scheduling, and captions.

Each one then gets its own specific description, which is what tells Claude when to invoke it, and its own switch in her skills list. She can turn off the captions skill while the others stay available. Skills are offered on Free, Pro, Max, Ultra, Team, and Enterprise plans and need code execution enabled.